**`CLAUDE_CONFIG_DIR` with `--setting-sources user`**

`CLAUDE_CONFIG_DIR` points Claude Code at a configuration directory in place of `~/.claude`, and `--setting-sources user` turns off project configuration such as `.claude/settings.json`, `CLAUDE.md`, and `.mcp.json`. Used together from an empty directory, with the variable set to a fresh directory, they start a session with none of your own configuration. Use this test when a problem persists under `claude --safe-mode` or your settings themselves are suspect. Managed settings still apply, and connectors still load if you log in with a claude.ai account.